A newsletter-summarizing app found a cheaper Claude tier that passes its eval at low effort, and the developer is ready to stop looking. The model × effort walk, which steps down a tier after each passing model and effort pairing (a cell), would keep going. Replayed on a measured ordinary-workload eval, it reached the eventual winner in two cells: the entry cell passed at low effort, and so did the tier below once the prompt was clean. The walk then probes the next tier further down, a question the real program never asked. His next run should be that lower tier, provided it projects under the current best cost. The walk never fires the expensive corner by itself, so a quality probe has to be declared; in that replay the frontier-tier cell filled the role.